The Translation Rulebook defined by `templates/RULEBOOK.md` in the Claude Code Migration Kit is "read-only inside any loop." Agents that implement, review or fix translated code consult it while they run, but they do not edit it. A proposed amendment is queued for the human running the migration, and it is applied between batches of work, never in the middle of one.